When importing scvi-tools fails, missing dependencies are the likely reason, and running `pip install scvi-tools[all]` is the suggested remedy. When a model trains but its loss comes out as NaN, the suspects are bad data or the learning rate, so the first check is for all-zero cells or genes. Both diagnoses are rows of the Quick Diagnosis table in the troubleshooting guide that ships with the scvi-tools skill of Anthropic's bio-research plugin.